The server-side classifier became the default for auto mode in version 2.1.278 of Claude Code, Anthropic's agentic coding tool. The change applies to Claude API and Enterprise users, and to sessions on Bedrock, Vertex, Foundry and gateways. This classifier runs on the server and does not charge for classifier overhead. If Claude Code falls back to a billed classifier, it shows a warning. Details are documented at https://code.claude.com/docs/en/auto-mode-classifier-billing.